# Design note: two ways a command leaves the sandbox in the Python Agent SDK

The sandbox settings of the Claude Agent SDK for Python offer two routes for running a command unsandboxed. They differ in who makes the decision.

**Route 1: `excludedCommands`.** The developer lists commands in advance, such as `["docker *"]`. When an entry applies, the call is taken out of the sandbox automatically. The model plays no part in it.

**Route 2: `allowUnsandboxedCommands`.** With this option enabled (its default is `True`), the model can ask for an individual command to run outside the sandbox by setting `dangerouslyDisableSandbox: True` in the tool input. Claude Code evaluates permissions for that request.

A command that runs with `dangerouslyDisableSandbox: True` has full system access. An application that keeps route 2 open should therefore validate such requests carefully in `can_use_tool`, the permission callback passed in `ClaudeAgentOptions`.

Two details limit how much that callback protects. The first is that some requests never arrive at it. When an allow rule like `Bash(curl *)` approves a command, for example, Claude Code skips the handler. Allow rules are thus part of the sandbox boundary and need the same review as the handler.

The second is the permission mode. If `permission_mode` is `bypassPermissions` while `allowUnsandboxedCommands` is enabled, the model can execute commands outside the sandbox autonomously and without approval prompts, apart from the actions no mode auto-approves. This pairing effectively allows a silent escape from sandbox isolation.

A configuration that keeps the fixed exception and turns off model requests looks like this:

```python
sandbox_settings = {
    "enabled": True,
    "excludedCommands": ["docker *"],
    "allowUnsandboxedCommands": False,
}
```